**Our bootstrap server sends a Bedrock base URL, but the app ignores it**

*We deliver Claude Desktop on 3P settings from a bootstrap server. Our Amazon Bedrock proxy lives on a different domain than that server, and `inferenceBedrockBaseUrl` seems to vanish. What's going on?*

That key is origin-pinned. When the URL comes from a bootstrap server, its origin has to match the origin of `bootstrapUrl`, the server's address. Claude Desktop drops a URL with any other origin.

You have three ways forward:

1. Serve the proxy from the same origin as `bootstrapUrl`.
2. Set `bootstrapOidc`, which lifts the limit.
3. Put the value in an MDM profile, the local configuration file or the Enterprise Admin Console, where origin pinning doesn't apply.

A bootstrap-delivered base URL is also consent-required, so it may still wait for the user's approval.